Fatima, a grant writer, keeps a text note with her usual preamble: use British spelling, keep summaries short, here is what her organization does. She pastes it at the top of every Claude Cowork session, and she adds a second note when she works on one particular funder's files.

Standing instructions in Cowork replace that routine. They save her from repeating preferences, conventions, or background in every session, and they come at two levels. For her whole account, Global instructions apply to all Cowork sessions and are set in **Settings > Cowork**. For a single folder, she adds a file named `CLAUDE.md` to it describing how Claude should work there; working in a folder on her computer requires Claude Desktop. Her spelling and length preferences suit Global instructions, while the funder's conventions belong in that folder's `CLAUDE.md`.